**Will a refresh wipe what someone is typing?**

Tomás maintains a Claude Code mod, a plugin that draws its own interface, for logging bug reports. Its pane has a text box and refreshes often. He worries that a refresh in the middle of a sentence will erase a tester's half-written report, and he also wants a button that fills the box with a template.

Both needs depend on the `value` prop of the `Input` element. When the mod's `ui.render` hook draws the pane again while the user types, the field holds on to their text, provided the hook passes the same `value` on every run. Passing a different `value` swaps their text for the mod's.

```javascript
let draft = ''
// in the ui.render hook
Input({ key: 'report', label: 'Bug', value: draft })
// in the template button's onPress
draft = 'Steps to reproduce: '
$.ui.invalidate('ui.render')
```

Tomás leaves `draft` unchanged during ordinary redraws.